Quarterly planning was two weeks away, and a product marketer needed to explain why her company kept losing a certain kind of deal, what competitors had been doing, and how buyers described their own needs. Once she had the findings, the sales content her colleagues relied on would also need revising.

Klue, a connector in the Claude marketplace, lists this kind of work among its uses for PMMs (product marketing managers). Its listing states that PMMs can use Klue's MCP to analyze win-loss patterns and competitive signals, research voice of buyer, and directly update content in Klue via Claude. The last part covers her second task: after the analysis, she can make the content changes in Klue through Claude itself, once Klue is connected to it.